**Q: Mod examples for Claude Code keep showing `($, e, next)`. What are those? Does the signature change per event?**

The signature doesn't change. A mod is a Claude Code plugin with JavaScript or TypeScript event handlers called hooks, and Claude Code passes every hook the same three arguments:

- `$` is the mods API. It holds every method a mod can call to reach outside itself, grouped in namespaces such as `$.ui` and `$.command`.
- `e` is the event's input as plain data, such as a tool call's name and arguments.
- `next` is the next handler, which passes the event onward.

This JavaScript hook uses all three:

```javascript
on('tool.call', async ($, e, next) => {
  $.ui.invalidate('ui.render')
  return next(e)
})
```

A hook that needs none of them can be written as `async () => { ... }`. For mods, run Claude Code v2.1.287 or later.